**Q: I'm new to contributing to the Anthropic SDK for Go. Am I right that the SDK is supposed to leave the caller's request alone and not repeat the API's validation?**

That's right, according to the repository's `REVIEW.md`. Its review instructions treat a client-side copy of validation that the API does as an Important issue. They treat code that validates, reorders, defaults or drops part of a request the caller built the same way, so filling in a default on the caller's request would be reported. A related rule covers unfamiliar values: code that fails on an enum member, union variant or field that this version of the SDK does not know is also reported as Important.